Access to Enterprise Frontier Safeguards (EFS), a beta feature that only approved companies can turn on, is arranged differently by platform. Amazon Bedrock customers obtain it through AWS. Customers of Claude Models on Google Cloud (Google managed) obtain it through their Anthropic account team. Where no account team exists, the contact for the Google managed platform is the Anthropic sales team at https://claude.com/contact-sales.